**Worked example: specifying trials for a catalog lookup agent**

A team evaluates an agent, built on the Claude API, that searches a product database and reports matching items. Some cases have the agent insert rows, and in many cases the correct reply is that no product matches. The team writes three rules for the runner.

**Rule 1: rebuild state for every trial.** Case 12 inserts a product that case 30 would later find, so running them in a different order changes both scores. The runner therefore gives each (case, rep), meaning each repetition of each case, a fresh environment. No rows, files, git history, env vars or cached results survive from a previous trial, which also stops the agent from reading hints left by an earlier run.

**Rule 2: remove variance that the system did not cause.** The search tool returned rows in no defined order, and that order reached the model's prompt, so the tool's output is now sorted. A stochastic simulator that plays the customer gets a pinned seed, as does every other random choice. Scratch paths that embedded a timestamp are flagged as another source of run-to-run variance. Sampling parameters are set to the values intended for production.

**Rule 3: require "no match" to be stated.** This is a retrieval eval in which "none" is valid, so the team checks that the grader separates two situations:

| Response | Has the model answered? |
|---|---|
| States that no product matches | Yes, it asserted a negative |
| Empty, crashed, truncated or unparseable | No, the answer is missing |

Only the first row can earn credit on a case whose gold answer is "none".